A molecular biology technician checks her DNA preps on a NanoDrop spectrophotometer and wants to hand the results to a colleague with standard field names in place of the instrument's column headers.

The instrument-data-to-allotrope skill in the Bio-Research plugin (anthropics/knowledge-work-plugins) has a field classification guide that lists the NanoDrop mapping to the Allotrope Simple Model (ASM). Sample Name becomes `sample_identifier`. The A260 and A280 readings both map to `absorbance`, recorded with the wavelength. Concentration becomes `mass_concentration`, the 260/280 ratio becomes `a260_a280_ratio`, and Pathlength becomes `pathlength`. The guide notes that its instrument mappings are derived from the Benchling allotropy library and that the parser source code for the specific instrument should be consulted for authoritative mappings.